**Q: Apart from the training transcripts, what context should I hand the subagent that suggests the next change to my Claude app?**

In an eval hill-climbing round, give the analyzer subagent these inputs as well:

- The train rows of `results.jsonl`, so it sees every metric's per-case score.
- The train rows of `trajectory/scores.tsv`, so it sees how each case moved across every prior round.
- The current version of the artifact being iterated on.
- The agreed scope and the off-limits list.
- The metric this round targets.

On round 1, the target is the goal set at the start, passed along with the guardrail metrics that the change must hold. Both score files are limited to train rows, leaving out the held-out test cases.